**Q: How do I turn thinking off on Claude Fable 5.2, or at least cap it with `budget_tokens`?**

You can't do either. Adaptive thinking is always on for Claude Fable 5.2 in the Messages API. Sending `thinking: {"type": "disabled"}` returns a 400 error, and so does `thinking: {"type": "enabled"}` with `budget_tokens`. The two valid options are to leave `thinking` out of the request or to send the adaptive setting:

```json
{
  "thinking": {"type": "adaptive"}
}
```

Thinking depth is controlled by the effort parameter, which takes `low`, `medium`, `high`, `xhigh`, or `max` and defaults to `high`. When easy requests take too long or cost too much, choose a lower effort level for those turns.